Among Claude Haiku 5.5, Claude Sonnet 5.6, Claude Opus 5.6, and Claude Fable 5.2, the words "always on" accompany the thinking mode of three models. Those three are Sonnet 5.6, Opus 5.6, and Fable 5.2, and Claude Haiku 5.5 is the one specified without that phrase. The mode in all four cases is adaptive thinking, in which the model determines its own amount of thinking under the guidance of the effort parameter.